**`tokenize`, `unstrip` and `partialParse` on text that is not truncated JSON**

`tokenize` and `unstrip` are functions in `parser.ts`, part of the vendored partial JSON parser in the Anthropic SDK for TypeScript. They return `null` for text that is not truncated JSON, meaning text with an unknown word or character outside a string (including a backslash) or with a closing bracket that does not match the innermost open one. After that `null`, `partialParse` passes the original text to `JSON.parse`, and `JSON.parse` throws. The text is not repaired along the way.